**A conversation about file IDs in the Compliance API**

Two developers were looking at a failed download from Claude Platform's Compliance API.

**Ines:** My call under `/v1/compliance/apps/chats/files/*` returned a 400 `invalid_request_error`: `Invalid claude_file_id format: 'claude_gen_file_01TbR8wAcCeFhJkLnPqStUvX'`. The ID came straight from a chat message.

**Tomas:** From its `generated_files` array, by the look of it. That array mixes two forms, `claude_file_...` and `claude_gen_file_...`. The file endpoints accept the first and reject the second.

**Ines:** Do I have to branch on the prefix?

**Tomas:** Not for content or metadata. The generated-file endpoints, `/v1/compliance/apps/chats/generated-files/*`, take every ID in `generated_files`, in either form.

**Ines:** What else are the file endpoints for?

**Tomas:** IDs from the `files` array, and the IDs of project files, `claude_proj_file_...` among them.

**Ines:** Yesterday I saw different wording, `Invalid claude_gen_file_id format: '...'`.

**Tomas:** That is how the generated-file endpoints report an ID in a form they don't accept, such as a chat ID like `claude_chat_01H5CWunD7RpVJ5bHa8RCkja`. The wording tells you which family of endpoints you called.

**Ines:** And if the family was the right one?

**Tomas:** Then the ID was cut short or changed somewhere along the way. Copy it again from the response that gave it to you.

**Ines:** One more. I wanted to delete this generated file and nothing else.

**Tomas:** With a `claude_gen_file_...` ID you can't. Such a file cannot be deleted on its own. A generated file with a `claude_file_...` ID is a different case, with its own steps.